**Q: Is Claude Tag strictly question-in, answer-out? I want something that keeps working on a goal when nobody's asking.**

It isn't limited to single replies. In a channel, you can hand Claude Tag a job, also called a standing responsibility. With one, Claude doesn't wait for someone to ask. It works toward a larger goal on its own, determines what needs doing, and acts on that across days or weeks. Typical shapes include coordinating a launch or event that has many threads, owning a specific outcome such as finishing a migration by quarter end, and keeping continuity on months-long work while the people involved rotate.